`ext-apps/app-with-deps` is the bundle to inline into an MCP app widget's HTML instead of importing ext-apps from a CDN. Anthropic's `build-mcp-app` skill (in the `mcp-server-dev` plugin) explains that a CDN `import` of `@modelcontextprotocol/ext-apps` is blocked inside the widget's iframe, citing its transitive SDK fetches, and that the widget then appears as a blank rectangle with nothing rendered. The bundle-inlining pattern is given in the skill's `iframe-sandbox.md` reference.